A market-research service sells reports with a spending limit per job. One customer upgrades mid-job and needs more headroom, while another asks to spend less than planned. The developer assumed that the limit chosen at the start was fixed.

For a Claude Managed Agents (beta) session created with a `budget`, its cost cap, UpdateSession at `POST /v1/sessions/{session_id}` can move the cap higher or lower. The rule is that the new value must exceed the list cost that the session has already consumed.

Budget amounts are in cents, so "500" is $5. If a session has consumed $3 of list cost, a cap of "500" can drop to "400" or rise to "900", but it cannot be set to "300" or "200". The TypeScript method is `client.beta.sessions.update`, with the `managed-agents-2026-04-01` header added automatically.